Which team, over which dates, and across which products? Those are the three things a user picks to get an account of a team's work with Claude and its cost. The selections are the inputs to a smart report, a feature that is generally available for Claude Enterprise, and Claude produces the report by reading a sample of the chosen team's transcripts.